**`src/activity.ts` in the Chat SDK × Managed Agents quickstart**

`src/activity.ts` implements the fan-out for the activity feed, the live view of the tool calls that the research analyst makes, and the fan-out is in-process. If a host sends `/api/activity` to a different instance than the one handling the turn's `/api/chat`, the feed stays empty for that turn. The effect is cosmetic, and the chat itself is unaffected.